Error code `-32022` in a response from a Model Context Protocol (MCP) server on revision `2026-07-28` means that the server does not implement the protocol version declared in the request. A client reads `data.supported` to see the available versions and `data.requested` to see the rejected one.

```json
{"jsonrpc": "2.0", "id": 1, "error": {"code": -32022, "message": "Unsupported protocol version", "data": {"supported": ["2026-07-28", "2025-11-25"], "requested": "1900-01-01"}}}
```

The name of this JSON-RPC error is `UnsupportedProtocolVersionError`.